# Worked Example: A Revenue Dashboard in Claude Design

Priya, a sales analyst with no design background, wants a dashboard mockup. She uses Claude Design, in which Claude generates a design on a canvas next to the chat.

**Supplying references.** Her team has a slide deck whose style she likes, so she attaches it along with a screenshot of a competitor's product. Existing decks, documents, wireframes, screenshots and images suit "make it look like this" requests, and she can add more at any point in the project. If a code repository existed, linking it would let Claude understand its components, architecture and styling patterns, making the prototype more production-ready.

**Writing the prompt.** A good prompt covers four things: goal, layout, content and audience. She writes:

> Create a dashboard showing monthly revenue with filters for region and product line. Put metrics in the top row and the chart below. Regional sales managers will use it.

The dashboard is the goal, the rows are the layout, revenue and filters are the content, and the managers are the audience. If Claude needs more information, it asks clarifying questions.

**Refining the first version.** She matches each change to a method:

- A settings panel on the right side is a new section, so she requests it in chat.
- Larger padding on one button is a component-level fix, so she leaves an inline comment by clicking that button on the canvas.
- A chart that needs nudging is a quick visual change, so she drags and aligns it herself.

**Getting a second opinion.** In chat she asks, "Show me 2–3 alternative layouts for this page." She then asks Claude to explain its design decisions, suggest improvements and review the design for accessibility.